Kwame administers a fleet of Claude Code self-hosted runners (public beta, Team and Enterprise plans). He learns that Anthropic's control plane can send rule lists for the auto mode classifier along with a session, and he wants none of them to loosen what sessions may do.

`--server-auto-mode-lists <mode>` decides which lists reach the session. The lists are `environment`, whose entries can make the classifier allow more or less; `soft_deny`, whose entries block actions; and `allow`, the exceptions to `soft_deny`. The default, `no-allow`, applies the first two. `all` applies three. `none` applies none, which rules out loosening from these lists but also drops the `soft_deny` restrictions.

```bash
--server-auto-mode-lists none
```

The variable is `SELF_HOSTED_RUNNER_SERVER_AUTO_MODE_LISTS`. An invalid value stops the runner at startup, and v2.1.295 or later is required. No runner setting makes the control plane ask for the lists to be applied.